**Whenever validating a user's OAuth credential returns anything other than OK, we send them back through the login flow. Is that the right policy?**

It's too broad. In Claude Managed Agents (beta), `mcp_oauth_validate` checks an `mcp_oauth` credential stored in a vault and returns one of three top-level `status` values, only one of which calls for re-authorization:

- `valid`: the token works, so do nothing.
- `invalid`: the grant no longer exists, or the OAuth server rejected the refresh with a 4xx. Prompt the end user to re-authorize.
- `unknown`: the failure is transient, meaning a 5xx, a 429 or a network failure. Wait, then try again.

In Python:

```python
validation = client.beta.vaults.credentials.mcp_oauth_validate(
    credential.id,
    vault_id=vault.id,
)
needs_reauth = validation.status == "invalid"
should_retry = validation.status == "unknown"
```

Note that a 429 belongs with `unknown`, although it is numerically a 4xx.